# Prompt review: a data question for Claude Cowork

An analyst drafted this prompt for Claude Cowork after a stakeholder asked about gross margin in EMEA:

```
Pull EMEA margin numbers for this quarter.
```

**Comment 1: the question has been paraphrased.** The stakeholder's own words are missing. Paste them verbatim so that the answer stays on what was asked and uses the terms the asker used.

**Comment 2: it requests a figure and no explanation.** Ask "what's driving the move". That wording calls for the breakdown behind the number, meaning which segment, which change and which date.

**Comment 3: nothing here can be reused.** Request a chart spec for the dashboard, which the stakeholder can refresh without help next time.

The revised prompt covers all three:

```
Here's the question from the business: "Why is gross margin down in EMEA this quarter?" Write the SQL to answer it, run it against the warehouse, and tell me what's driving the move. Then give me the chart spec to add to the dashboard so nobody has to ask again.
```

**Comment 4: two additions improve the draft.** Append "flag anything you're not confident about" so you know where to look first during review. Also drop an example you like into the working folder that Cowork is pointed at, and Cowork will follow its structure and voice.

**Comment 5: keep what works.** When the result meets your standard, save the task as a skill of your own, or customize `/write-query`, the SQL-writing skill in Cowork's Data plugin:

```
Make what we've done in this task so far into a skill, or edit the /write-query skill with my feedback.
```